**Allowing a version: effects while it lasts and after**

Allowing, done in claude.ai, changes how the Claude Enterprise Plugins API treats a plugin version whose content scan failed. For as long as the API reports that scan as `warn`, the version can be served to members and can be set as the served version. Once the version stops being allowed, the API shows the verdict of its newest completed scan, and a served version reading `fail` or `unknown` is withheld from members. Allowing a version whose scan already reads `warn` leaves its `content_scan` unchanged.